**Typing fails, a click misses the display, a capture breaks**

These three problems look unrelated, yet an application running the computer use toolset (`computer_toolset_20260801`) on the Claude API reports them all in one way. For a click aimed beyond the display bounds, the reply could be the following, with wording of your own choosing:

```json
{
  "type": "tool_result",
  "tool_use_id": "toolu_01Yc5h8UmZ2xNv4qA7bP9fRd",
  "toolset_name": "computer",
  "content": "Error: Coordinates are outside the display bounds.",
  "is_error": true
}
```

Swap the message and it serves for a failed screenshot or an action that won't run. The field that marks it as a failure is `is_error`.